**Q: Shape of a download entry for a Claude connector tool? And can the name include a path?**

Each entry, called a download target, goes in the `downloads` array under `_meta["io.modelcontextprotocol/files"]` of a result whose `resultType` is `complete`. This one offers a CSV file:

```json
{
  "name": "q3-orders.csv",
  "mimeType": "text/csv",
  "size": 20971520,
  "digest": {
    "algorithm": "sha-256",
    "value": "Oc8Nw8lkNGMsrnY87ttPsxM_LQMU2sEeeLbd6zmwGmI"
  },
  "url": "https://download.example.com/d/01JD3V9P4Q?sig=...",
  "credentials": "omit"
}
```

A path isn't allowed. The `name` must be a file name with an extension and no folders, so `q3-orders.csv` fits while `reports/q3-orders.csv` doesn't. Claude can shorten or change the name, so the saved file may be called something different. The shape comes from the experimental MCP File Uploads and Downloads extension and may change.